**Private disclosure instead of a GitHub issue**

A public GitHub issue is the wrong place for this kind of security report; the private route is Anthropic's responsible disclosure program. Reporters can look up its present channel, along with its safe-harbor terms, at https://www.anthropic.com/responsible-disclosure-policy. This is the instruction given to anyone who discovers a security issue in the Claude Security plugin, the vulnerability-scanning plugin for Claude Code, and it comes from that plugin's security policy.